**My `checkout` hook puts source files in place without using git. Do I need a dummy `.git` to satisfy the Claude Code self-hosted runner?**

No dummy is needed. After a `checkout` hook runs, the runner checks that `.git` is present, and you can skip that check with an environment variable on the runner:

```
CLAUDE_RUNNER_SKIP_GIT_VERIFY=1
```

This is the setting to use when your hook materializes a non-git source. It's unset by default and has no matching CLI flag, since the runner reads it from the environment only. Self-hosted environments, where runners execute Claude Code cloud sessions on your hosts, are in public beta on Team and Enterprise plans.